The "not found in available tools" message from the Claude API, as in "Tool reference 'unknown_tool' not found in available tools", comes with HTTP 400. It says that a `tool_reference`, the block that points to a tool discovered through tool search, names something absent from the request's `tools` array. The remedy is a complete definition for every tool that could be discovered:

```json
{
  "name": "my_tool",
  "description": "Full description here",
  "input_schema": {
    "type": "object"
  },
  "defer_loading": true
}
```